**Running `/goal` headless with `claude -p`. How do background-task check-ins get delivered there?**

Only at the end of a turn. A check-in is Claude Code's request that Claude review background work that has kept a `/goal` waiting, 30 minutes by default. Once one is due, Claude Code delivers it at the end of the next turn that finishes with that work still running. A non-interactive session, like the one below, has no other delivery route:

```bash
claude -p "/goal CHANGELOG.md has an entry for every PR merged this week" --permission-mode auto
```

Interactive sessions get turn-end delivery too, and from v2.1.236 they can also receive a check-in while idle. Check-ins of any kind require Claude Code v2.1.234 or later.